Where does Claude lose the most ground compared with English? Among the languages Anthropic reports, the largest drops appear in three. With Claude Sonnet 5.6, Bengali retains 98.0% of the English score, Swahili 97.7% and Yoruba 95.0%. With Claude Haiku 5.5 the same order holds, at 95.4% for Bengali, 94.0% for Swahili and 87.0% for Yoruba. These numbers are zero-shot results on Global-MMLU, a multilingual benchmark, expressed relative to each model's own English result.